After a protocol version is refused, a Model Context Protocol (MCP) client can see which versions the server does support. In this response the client requested `1900-01-01`, while the server supports `2026-07-28` and `2025-11-25`:

```json
{"jsonrpc": "2.0", "id": 1, "error": {"code": -32022, "message": "Unsupported protocol version", "data": {"supported": ["2026-07-28", "2025-11-25"], "requested": "1900-01-01"}}}
```

Both members of `data`, the string array `supported` and the string `requested`, are mandatory in MCP specification version 2026-07-28. They belong to the `error` object of `UnsupportedProtocolVersionError`.